A lab manager at a university research group generated a token for the one GitLab project that holds the group's analysis scripts. Opening the connection form, she sees a field that asks for a personal token and worries that she made the wrong kind.

She can carry on. In the Claude Tag GitLab connector form, the field labeled **Claude's personal access token** also accepts project access tokens and group access tokens. The value to paste there is the token from GitLab, which starts with `glpat-`, so the prefix gives her a quick check that she copied the right string. A project token suits her case because she needs only one project. A personal access token from a dedicated service account is the recommended option, since one identity covers every group that the account is added to.